**Quick check before I build on this: if I pull a cloud Cowork session's transcript from the Compliance API, I get the tool calls but not the thinking, correct?**

Correct. Anthropic's Compliance API retrieves the transcript of one remote session (a Cowork session running in an Anthropic-managed cloud environment) through this endpoint:

```
GET /v1/compliance/apps/sessions/remote/{claude_remote_session_id}/messages
```

The transcript covers the user's prompts, the assistant's responses, and tool calls together with their results. Two kinds of content are left out: thinking blocks and images. The `{claude_remote_session_id}` segment of the path identifies which session's transcript comes back.